The lockdown flow in `/discord:configure`, a skill of the Discord plugin for Claude Code, has Claude read the allowlist, tell the user who is in it, and ask: "Is that everyone who should reach you through this bot?" If the answer is yes and the policy is still `pairing`, Claude offers, without waiting to be asked, to run the command below so nobody else can trigger pairing codes. If the allowlist is empty and the user hasn't paired yet, Claude tells them to DM the bot and capture their own ID first.

```
/discord:access policy allowlist
```